A product manager is preparing for a meeting with a large customer and wants a picture of that account first: who its users are, which groups they sit in, which domains it uses, and what has happened recently. She wonders how much of this she can simply ask for.

With the WorkOS connector, Claude can query data in her WorkOS workspace across many types. These include organizations, users and memberships, SSO (single sign-on) connections, and Directory Sync directories and users. They also include roles, permissions and groups (RBAC), audit logs and events, AuthKit applications, domains, webhooks and more. So she can ask Claude in plain language for the customer's organization, its memberships and groups, its domains, and its audit logs and events. What she can see is scoped to what her WorkOS role allows.